The Problem Inversion Toolkit is Phase 8 of the Skill 9 Meta-Framework in the scientific-problem-selection skill of Anthropic's Bio-Research plugin. It uses Skill 7 and takes about 1 day. The researcher reviews three inversion strategies, pre-plans how to apply them to likely obstacles, and creates a 1-2 page Problem Inversion Analysis along with a quick-reference guide for crisis. The phase is preparatory. It may not be needed right away, but a framework will be ready when a crisis hits.